During a call with a department head, Chen needs a quick answer about which connectors the staff of their Claude Enterprise organization are barred from requesting in claude.ai, and he has only a terminal open. A single curl command against the Claude API's List Connector Request Blocks endpoint returns them, most recently set first:

```bash
curl https://api.anthropic.com/v1/organizations/connector_request_blocks \
    -H 'anthropic-version: 2026-10-21' \
    -H 'anthropic-beta: ce-connectors-2026-09-16' \
    -H "Authorization: Bearer $ANTHROPIC_API_KEY"
```

`$ANTHROPIC_API_KEY` must hold an Admin API key with `read:connectors` or `read:org_audit`, or a Compliance Access Key with `read:compliance_org_data` while the Compliance API is enabled. Leaving out the `anthropic-beta` header produces a `404`. The Connectors API is in beta and is unavailable to Claude Platform (Claude Console) organizations and to those with HIPAA readiness enabled.